The AI Lawyer plugin for Claude includes a connector that shares the plugin's name, AI Lawyer. This connector connects to the address mcp.ailawyer.pro. On the Claude marketplace listing it appears as the first entry under "What's included", above the five skills that come with the plugin for legal research, contract review, drafting, case organization and setup.